Every week, Jun processes the same kind of quality-control readout from a sequencing core and writes the same kind of short report. The steps barely change, and doing each one by hand eats his Fridays.

For routine work that repeats, the Claude Academy course AI Fluency for Scientists (beta) describes the role "You running the system". The AI does the whole workflow, and the scientist is not inside it. Instead, the scientist watches the results, sees how well the workflow performs, and fixes its weakest step. Jun would stop touching each report and look across several weeks of output; if the summary step keeps missing something, that is the step he improves. He stays accountable for the reports, as in every role the course lists.